Three omissions are allowed for a public body (finance figure, majority owner, registration details), three for a public university (finance figure, majority owner, registration number), and one for a private university (registration number). In exchange, both public types supply a government web page that names them, and both university types supply an accreditation ID. Registration details remain required from separate legal entities and from labs, enterprises or funds that a government owns or controls. These rules belong to Anthropic's Enterprise Frontier Safeguards (beta) application.